Before an Unreal application joins or starts a meeting through the Zoom Meeting SDK, two setup stages come first. One takes place at project startup, when the Unreal plugin or wrapper is initialized. The next covers SDK init together with authentication, which follows the JWT/signature path. That opening order comes from the Unreal lifecycle workflow guidance in the Zoom plugin, a Claude plugin for planning, building and debugging Zoom integrations.